On Monday morning, six people in a logistics company's finance department report that they can't get into Claude, while the engineers log in without trouble. Over the weekend, the Owner of the company's Claude Enterprise plan had made the company login mandatory.

A likely cause is app assignment. When single sign-on (SSO) is enforced for Claude or Claude Console, users might be unable to log in if they aren't correctly assigned to the Anthropic app in the Identity Provider (IdP), the service such as Okta or Google Workspace that handles company logins. With SSO required, "Continue with SSO" is the option they must use, so email login is no fallback.

The administrator should open the IdP and confirm that the finance staff are assigned to the Anthropic app. The same check is worth making before enforcing SSO on a Team plan, Enterprise plan or Console organization.